**When Claude Code fast mode is the right choice**

Fast mode in Claude Code makes a supported model respond up to 2.5x faster for a higher price per token, which fits interactive work where waiting costs more than tokens do. Typical cases are iterating rapidly on code changes, debugging live, and working against a tight deadline. It fits poorly where latency matters little or budget matters a lot: long autonomous tasks, batch processing, CI/CD pipelines, and cost-sensitive workloads are better served by standard mode.